A sales enablement specialist wants to track a new signal across deals and recordings, arrange the results for her team, and add a newly met stakeholder. She checks whether the Claap plugin for Claude can build these things or only read them. The plugin has creation tools for fields, views, contacts and an admin automation:

```
create_admin_automation
create_company_field
create_company_view
create_contact
create_contact_view
create_deal_field
create_deal_view
create_recording_field
create_recording_view
```

The field tools cover companies, deals and recordings, and the view tools cover companies, contacts, deals and recordings. In Claap, AI fields are the structured labels applied to customer signals, and views are saved layouts of that data. Her stakeholder would be added with `create_contact`.